**Decision guide: does the Qualia Connect plugin for Claude cover the job?**

The Qualia Connect plugin, listed in the Claude marketplace, works by connecting an assistant to a person's Qualia Connect account. The questions below compare common needs during a closing with what the plugin's listing says it does.

**Do you need to know where your orders stand?** The plugin covers this. It lets you see which orders need attention, and it lets you check a given order's status, tasks and messages.

**Do you need to read paperwork?** You can read the documents that your title company shared.

**Do you need to reach someone about an order?** You can message the people on the order.

**Do you need to start a new title order?** You can place one with a title company you work with.

**Will a message or an order go out before you have seen it?** The listing says that it will not. Each message and each order is displayed to you in full, and sending happens only after you confirm.

**Do you want to check the tool list?** Eleven tools come with the plugin, given here in alphabetical order:

1. `ask_document_question`
2. `draft_message`
3. `get_current_user`
4. `get_document`
5. `get_order_details`
6. `list_orders`
7. `list_title_companies`
8. `missing_functionality`
9. `place_order`
10. `send_message`
11. `show_order_progress`